**The definition of done in a Claude Tag prompt**

A definition of done is the part of a Claude Tag bug-fix prompt that states the conditions under which the task counts as finished. It gives the session a finish line it can check itself against. In the Slack message below, the last sentence is the definition, and it sets two conditions: CI is green, and the pull request links back to the thread.

```text
@Claude in acme/data-pipeline, reproduce the bug in this thread, fix it, and open a draft PR. Done means CI is green and the PR links back here.
```